Rather than copy a style guide into her project, a developer on a news site tells Claude, through a reusable instruction folder in Claude Code, to download the latest guide from a partner's website each time. She reviewed the folder months ago and considers it safe.

The folder is an Agent Skill, and Skills that fetch data from external URLs pose particular risk. Whatever comes back might contain malicious instructions. Her earlier review does not settle the matter either, because even a trustworthy Skill can be compromised if its external dependencies change over time. The partner's page today may differ from the one she read.

The concern is live in Claude Code, where Skills have the same network access as any other program on the computer. Skills can package resources alongside their instructions, so she can bundle a reviewed copy of the guide and remove the download.